**Q: I want my Claude Managed Agents setup to use subagents, and maybe an advisor too. Which part of the configuration controls that? I was looking for separate fields for each.**

One field covers them. The agent object, the saved configuration created at `/v1/agents`, has a `multiagent` field that configures subagents, dynamic workflows and the advisor. Its type is an object, unlike `tools`, `mcp_servers` and `skills`, which are arrays. Because the agent API is flat, `multiagent` sits at the top level next to `name` and `model`. It is optional, so an agent that uses no subagents, dynamic workflows or advisor can be created without it.